**feature-risk-assessment: limits on scope and authority**

The feature-risk-assessment skill in the product-legal plugin of Anthropic's claude-for-legal repository lists things it does not do. It doesn't assess every feature, since most features get a launch review, the plugin's broader check, and nothing more. It also doesn't make the decision about the feature. The skill's role is to frame the decision, after which someone with authority picks an option.